A crossword publisher's agent checks puzzle grids with scripts and word lists that need no network. Its developer has started hand-writing deny-all network rules for the pods that run those scripts.

Self-hosted Claude Managed Agents on Kubernetes has a setting for this. In `cma-values.yaml`, the values file of the sandboxes Helm chart, `egress.mode` decides what a sandbox (the pod that runs the agent's shell and file tools) can reach, and its default is `closed`. A `closed` sandbox reaches your servers and the dispatcher, which assigns sessions to pods, and has no DNS server. `pip install` and `curl` to a website both fail there, which costs the grid checker nothing.

Without DNS, the sandbox needs the server's IP address, set under `egress.closed.hosts`. This command prints it:

```bash
kubectl -n cma-server get svc cma-server -o jsonpath='{.spec.clusterIP}'
```

If the server values file has `earlierNames: true`, that Service is named `cma-onprem`. Data can still leave a `closed` sandbox.